`no route for host` is logged by the proxy in an MCP tunnel on Claude Platform (research preview), the component that forwards requests to upstream MCP servers. It has two causes: `tunnel_domain` does not match the domain assigned to the tunnel, or `config.yaml` was edited without restarting. Set `tunnel_domain` to the exact domain shown on the tunnel detail page, then restart the proxy:

```bash
docker compose restart mcp-proxy
```